**Lookback window risk for oversized turns**

The 20-block lookback window can cause automatic prompt caching (top-level `cache_control` on the Claude API) to miss the previous cache entry. The risk arises when a single turn appends more than 20 positions. Positions are not the same as raw blocks: a run of consecutive `tool_use` blocks collapses to one position, and a run of `tool_result` blocks does too. Turns that still exceed 20 positions after that collapsing call for explicit `cache_control` breakpoints on content blocks.